A data analyst on a support team sees staff rewriting AI-drafted replies all day, and she asks how those edits could be used to measure and improve the drafts. Assembled, whose Assist product relies on Claude, built an evaluation system around this idea. According to Anthropic's case study, every support agent response goes through the system, creating a golden dataset, a reference set for comparison, which Assembled uses to measure AI model performance. When agents modify AI-generated responses, the system analyzes those changes to continuously improve accuracy. The case study reports that this approach helped produce large gains: for one major customer, accuracy jumped from 62% to 90% across hundreds of categories.